Adaptive thinking, the Claude API mode in which Claude determines its thinking allocation dynamically, brings interleaved thinking with it automatically. Interleaved thinking is the ability to think between tool calls, including after tool results come back. The automatic behavior does not extend to manual extended thinking: in that mode, support for interleaved thinking depends on which Claude model handles the request.